**Q: I've got deny lists, allow lists, per-command lists and a callback in the Anthropic Sandbox Runtime. My guess is the deny list is checked first and the callback last. Right?**

A: Your guess is right. The Anthropic Sandbox Runtime evaluates a connection in this order:

1. A `network.deniedDomains` match denies.
2. A `network.allowedDomains` match allows.
3. `network.strictAllowlist` denies.
4. A match in the list registered with `registerCommandNetworkLists` for the id the connection presents allows.
5. The ask callback passed to `SandboxManager.initialize` decides if there is one; otherwise the connection is denied.

A per-command entry therefore never overrides a configured `deniedDomains` entry, and under `strictAllowlist` both per-command lists and the callback go unused.